Generating 4 million tokens of batched output costs $40 at $10 / MTok (MTok is one million tokens) and $50 at $12.50 / MTok. The matching input rates are $2 / MTok and $2.50 / MTok. These are the Opus prices of the Message Batches API, Claude's asynchronous bulk request feature. A developer gets the lower pair by choosing Claude Opus 5.6 or Claude Opus 5.5, and pays the higher pair with Claude Opus 5, Claude Opus 4.8, Claude Opus 4.7, Claude Opus 4.6 or Claude Opus 4.5.